**I'm new to MCP tunnels on Claude Platform. What actually happens when `setup init` runs? Do I need to make the tunnel and certificates first?**

You don't have to prepare either one. `setup init` is a subcommand of the setup component for MCP tunnels (a research preview feature), and it handles these steps:

1. It attaches to an existing tunnel, or creates one when you supply no tunnel ID.
2. It generates a certificate authority (CA) and a server certificate.
3. It registers the CA.
4. It retrieves the tunnel token.
5. It writes all outputs to the destination set by `--output`.

If you have created a tunnel already, pass its ID with `--tunnel-id` and the command uses it. The certificates that the command generates meet the tunnel's certificate requirements automatically.